Full Protocol Mode of the clinical-trial-protocol-skill, in Anthropic's anthropics/healthcare repository, begins with Step 0 (Initialize Intervention) and Step 1 (Research Similar Protocols), then writes the protocol. Step 2, Protocol Foundation, generates sections 1-6, covering foundation, design and population. Step 3, Protocol Intervention, generates sections 7-8 on intervention details. Step 4, Protocol Operations, generates sections 9-12 on assessments, statistics and operations. Step 5, Generate Protocol, creates a professional file ready for stakeholder review. The README describes such protocols as preliminary, without FDA or IRB approval.